**Doesn't cloudflared get its ingress rules pushed down? My MCP tunnel runs `tunnel --no-autoupdate run` and answers 503 to everything.**

Not in the manual flow. When MCP tunnels on Claude Platform (research preview) are installed without programmatic access, no ingress rules are pushed. The `--url` flag is what gives cloudflared its forwarding target, and your command lacks it. With no route for incoming requests, cloudflared returns a 503 on each one.

Restore the full command on the `cloudflared` service in `docker-compose.yaml`:

```yaml
command: tunnel --no-autoupdate run --url http://localhost:8080
network_mode: "service:mcp-proxy"
```

The address `localhost:8080` is the MCP tunnel proxy, which cloudflared reaches because the `network_mode` line places it in the proxy's network namespace.